**The `thread_sessions` dictionary**

`thread_sessions` is a Python dictionary in the Claude Cookbook's Slack data analyst bot that maps a Slack thread timestamp (`thread_ts`) to a Claude Managed Agents session ID. The bot adds an entry after creating a session and looks it up so that follow-up replies land in the same session. The dictionary starts empty each time the bot launches, so it has to be persisted to a database for conversations to survive restarts.

```python
thread_sessions: dict[str, str] = {}

# after creating a session for a thread
thread_sessions[thread_ts] = session.id
```